`client.Beta.Sessions.Events.WithRawResponse.StreamStreaming(session.ID)` opens an event stream for a Claude Managed Agents session (beta), and it is the first call a C# client makes when reconnecting. The session's status is read second and its event history third.

```csharp
var events = client.Beta.Sessions.Events;
using var stream = await events.WithRawResponse.StreamStreaming(session.ID);
var status = (await client.Beta.Sessions.Retrieve(session.ID)).Status;
var history = (await events.List(session.ID)).Paginate();
```

A stream delivers only events that come after it opens, and the history supplies the earlier ones.